**The first upload to a connector stops for approval**

A project coordinator asks Claude Code to send a report from his laptop to a project-tracking connector, then leaves for lunch. On his return the session is waiting at a permission prompt, although he had an allow rule for that tool and was in auto mode, where a classifier model reviews actions instead of him.

This is expected. The first file transfer from his computer to each connector other than Google Drive, Gmail, and Microsoft 365 shows a permission prompt. A matching allow rule doesn't remove it, and the prompt still appears when the classifier allows the transfer.

The requirement applies per connector, so a first transfer to a second such connector prompts him as well. He should stay at the keyboard until he has answered that first prompt.